Scalable databases, secure login, file uploads and live updates make up the backend that Lovable's Claude Marketplace listing says is set up automatically for users, under the heading "Get a production-ready backend for scale". Chat, image generation and text analysis are the listing's examples of AI features, which it claims can be added in minutes. Lovable is a platform for building full-stack apps and websites through conversation.